# Replacing hand-built JSON in a Rust ticketing system

The help-desk software at a bike-share company is written in Rust. To draft replies with Claude, one developer assembled JSON bodies by hand and pulled values out of the responses by string key, and misspelled field names kept slipping into production.

The Anthropic Rust SDK fits this codebase. It is a library that gives Rust applications access to the Claude API, and each request and each response has its own Rust type. A request is a `MessageCreateParams` value, and the reply is a typed message with methods such as `text()`. The library is also async, so calls are awaited like the service's other I/O:

```rust
let message = client.messages().create(params).await?;
println!("{}", message.text());
```

The Rust SDK is still in beta, so a minor release before 1.0 may contain breaking changes.